Subjects in the identity tokens at a theater box-office company always follow one layout: project, environment, then a job number that changes on each run. The engineer wants keyless Claude API access that keys on the stable opening part.

A Workload Identity Federation rule offers `subject_prefix` for an issuer that always writes the subject in the same format. Two details matter when setting it with Anthropic's Terraform provider.

First, the prefix should name your organization or project, along with the branch or environment. Second, the trailing `*` is significant. With no `*` at the end, a `subject_prefix` matches only when it equals the whole subject. Because the box-office job number varies, a value covering just the project and environment would never equal a full subject. The engineer writes the project and environment and ends the value with `*`.